**Q: What's a fair way to test Claude Opus against Sonnet on my own work?**

Choose two recent tasks, one bounded and one long and multi-step, and run each on both models.

1. Before running anything, define what a good result looks like.
2. Give Opus and Sonnet the same prompt and files, in a new chat, at default effort.
3. Continue until the result is one you'd use, counting follow-up turns and retries.
4. Compare the results one task at a time. Long tasks with more steps and judgment may show clearer gains.

If the turn counts are about equal, either model suits that work, so keep your usual one. If one needed fewer turns or found something that matters, use it for that kind of work.